When a summary comes back, a pottery studio's glaze adviser can't tell which part of the chat it covers. The Python code sent the history off on another thread, the potter asked two more questions, and the list is now longer than what Claude summarized.

Background compaction on the Claude API (beta `compact-2026-09-04`, select models) handles this with two steps at launch: note the message count, and hand the request a copy.

```python
sent = len(history)
pending = executor.submit(
    client.beta.messages.create,
    model="claude-opus-5-6",
    max_tokens=16000,
    system=SYSTEM,
    betas=["compact-2026-09-04"],
    messages=history.copy(),
    compaction={"type": "summarize"},
)
```

Here `executor` is a `ThreadPoolExecutor` and `SYSTEM` is the system prompt. The history goes on growing during the request, so its later length says nothing about what was summarized. The saved `sent` value tells the swap how many messages to take off the front.